**`prompt_verdict_timeout_ms` and `final_verdict_timeout_ms`**

These two numeric fields belong to the `inference_hooks_config_updated` activity in the Claude Compliance API feed (`GET /v1/compliance/activities`), which logs the creation or update of an organization's Inference hooks configuration. Both are measured in milliseconds. `prompt_verdict_timeout_ms` gives the time inference waits for the Inference hooks verdict on the prompt. `final_verdict_timeout_ms` gives the time it waits for the verdict on the response.